The `path` field of an UpdateMemory request renames or moves a memory, a text document in a Claude Managed Agents (beta) memory store. The memory is identified by its `mem_...` ID in the URL, and the new location is sent as `path`:

```
POST /v1/memory_stores/{memory_store_id}/memories/{memory_id}

{"path": "..."}
```

Sending `content` in place of `path` edits the text instead. Sending both fields renames the memory and changes its text in the same request.